A ticketing platform for concert venues deployed its Claude Enterprise MCP tunnel with Helm on release 3.0.0 or later, without supplying its own server certificate. An Owner has asked the on-call engineer which certificate authority (CA) this cluster uses, ahead of a revocation.

The engineer reads the CA certificate from the install's Kubernetes secret and prints its SHA-256 fingerprint:

```bash
kubectl -n mcp-tunnel get secret mcp-tunnel -o jsonpath='{.data.ca\.crt}' | base64 -d |
  openssl x509 -noout -fingerprint -sha256 | cut -d= -f2 | tr -d : | tr A-F a-f
```

The output is 64 hexadecimal characters that identify this install's CA under **Certificates** on the tunnel's page. If the install has another install name, that name replaces `mcp-tunnel` in the command. The engineer repeats the check for each install first, since any install still using a revoked CA fails requests immediately, until an Owner adds it again or the team replaces it.